A publish to an existing dashboard is refused if it was not preceded by a read, according to `live-dashboard.md` in Anthropic's Claude for Manufacturing plugin. Updating the Operations Command Center or Quality Register on a later run therefore takes two calls in order: fetch the page by its URL, then publish against that same `url`. The fetch is the `Artifact` action `read`.